**Why `ant` may disregard `ANTHROPIC_BASE_URL`**

An `ant` command can disregard `ANTHROPIC_BASE_URL` even though it is set, and likewise skip `Authorization` or `X-Api-Key` lines placed in the `ANTHROPIC_CUSTOM_HEADERS` variable. That behavior applies to Claude API requests made under a named profile, except when a key or token is piped in. The fix for reaching a proxy or gateway is to put its address in the `--base-url` flag or in the profile's `base_url` setting. The flag that brings these rules into effect is `--profile`.